The founder of a two-person startup has been running Claude Code in an isolated environment with all permission checks turned off. He hears of a safer setting and assumes he can now move the work onto his main machine and stop worrying.

Anthropic's guidance says otherwise. The setting is auto mode, introduced on March 24, 2026, in which Claude makes permission decisions and a classifier reviews each tool call before it runs. Anthropic says auto mode reduces risk compared to `--dangerously-skip-permissions`, the flag that bypasses permission checks, "but doesn't eliminate it entirely." The classifier may still allow some risky actions, for example when user intent is ambiguous. For that reason Anthropic continues to recommend using auto mode in isolated environments. The founder can switch to auto mode, and following Anthropic's recommendation means keeping the isolated environment he already has.